# Decision Guide: Local or Remote MCP Server

In the Model Context Protocol (MCP), an MCP server is a program that provides context to MCP clients, the components through which an AI application connects to servers. The word "server" says nothing about location. It names the program serving the context data, and that program can execute locally or remotely.

The two options differ in transport. MCP's transport layer defines the communication mechanisms and channels that carry data between clients and servers, which includes transport-specific connection establishment, message framing and authorization.

**A local server fits when the program should run on the same machine as the AI application.**
- Its transport is STDIO.
- It typically serves a single MCP client.
- The filesystem server is an example. When Claude Desktop launches it, the server runs on the same machine because it uses the STDIO transport, and such a server is commonly called "local".

**A remote server fits when the program should run elsewhere and be used by many clients.**
- Its transport is Streamable HTTP.
- It typically serves many MCP clients.
- The official Sentry MCP server is an example. It runs on the Sentry platform over Streamable HTTP, and such a server is commonly called "remote".

Two questions help with the choice. The first is whether the server should run on the same machine as the application that uses it, which points to STDIO. The second is whether many clients are expected to connect to it, which matches the usual pattern for Streamable HTTP. The client counts are typical values and not fixed limits.